Developers who call Claude through Amazon Bedrock can have the SDK execute tool calls and manage conversation state for their Messages API requests. The same holds for the bedrock-runtime variant, listed as Amazon Bedrock (bedrock-runtime). All models are covered, and the support is beta. The SDK feature behind this is the tool runner. For both Bedrock platforms, the Messages API is the only API named in its availability, with no entry for Managed Agents.